**`download_kind` and `skill_id` on `claude_skill_downloaded`**

`download_kind` and `skill_id` are both required on the `claude_skill_downloaded` activity, the Claude Compliance API record (from `GET /v1/compliance/activities`) of a member explicitly downloading a skill's files to their device. `skill_id` identifies the downloaded skill. `download_kind` states how much was downloaded: "bundle" for the whole bundle, "file" for one file, "instructions" for only the instructions, or "unspecified".